Printing a quick answer that Claude produced with no reasoning first takes one Messages API call in Python. This version targets Claude Haiku 5.5:

```python
client = anthropic.Anthropic()

prompt = "Reply with one label (billing, bug, feature request): please add dark mode."

response = client.messages.create(
    model="claude-haiku-5-5",
    max_tokens=1024,
    thinking={"type": "disabled"},
    messages=[{"role": "user", "content": prompt}],
)

for block in response.content:
    if block.type == "text":
        print(block.text)
```

Running it on Claude Sonnet 5.5 means passing `model="claude-sonnet-5-5"` with `thinking={"type": "between_tools"}` instead. Either pairing needs `high` effort or lower, and either one is how the SDK's `thinking` parameter turns off up-front thinking.